A support engineer is puzzled: a plugin loaded for a single session keeps its tool list in one colleague's terminal but loses it in the desktop app.

Session-only plugins in Claude Code have ids ending in `@inline`. With the managed setting `allowManagedPermissionRulesOnly` on, Claude Code ignores their `allowed-tools` frontmatter when all three conditions hold:

- The session is a Code session or Cowork session, other than a cloud session, for which the Claude Desktop app itself starts Claude Code.
- The organization's managed settings set the key, not only an embedding host's parent settings.
- The session runs Claude Code v2.1.305 or later.

Outside those Desktop sessions, `@inline` plugins keep their `allowed-tools`, which accounts for the terminal case. The one exception is a plugin named `anthropic-skills`, which doesn't keep the field there either.